**Getting a Ruby object back from a structured output request**

*I've got my output class written for the Anthropic Ruby SDK. Do I need to convert it to a JSON schema for the request and then parse Claude's reply by hand?*

Neither step is needed. Hand the `Anthropic::BaseModel` class itself to `client.messages.create` as the `format` inside `output_config`, then read `message.parsed_output`:

```ruby
class FamousNumber < Anthropic::BaseModel
  required :value, Float
  optional :reason, String, doc: "why is this number mathematically significant?"
end

class Output < Anthropic::BaseModel
  required :numbers, Anthropic::ArrayOf[FamousNumber], min_items: 3, max_items: 5
end

message = client.messages.create(
  model: Anthropic::Model::CLAUDE_OPUS_5_6,
  max_tokens: 1024,
  messages: [{ role: "user", content: "give me some famous numbers" }],
  output_config: { format: Output }
)

message.parsed_output
# => #<Output numbers=[#<FamousNumber value=3.14159... reason="Pi is...">...]>
```

This request goes to Claude Opus 5.6, and `parsed_output` returns an `Output` instance whose `numbers` are `FamousNumber` objects.